# Injecting Audio and Video into a Zoom Video SDK for Linux Session: Stage by Stage

Raw data injection means sending custom audio or video into a session. The Zoom plugin's Linux guide for the Zoom Video SDK covers two injection classes: a virtual microphone that implements `IZoomVideoSDKVirtualAudioMic`, and a video source that implements `IZoomVideoSDKVideoSource`. Here they are named `MyAudioMic` and `MyVideoSource`.

**Before joining.** Both objects are attached to the session context, the structure later passed to `joinSession`. The microphone also needs audio connected and unmuted.

```cpp
session_context.virtualAudioMic = new MyAudioMic();
session_context.audioOption.connect = true;
session_context.audioOption.mute = false;
session_context.externalVideoSource = new MyVideoSource();
```

**Initialization.** Each class is given a sender object and keeps it. The microphone stores the argument of `onMicInitialize(IZoomVideoSDKAudioSender* sender)` as `audio_sender_`. The video source stores its sender as `video_sender_` in a callback with three parameters:

```cpp
virtual void onInitialize(IZoomVideoSDKVideoSender* sender,
                         IVideoSDKVector<VideoSourceCapability>* caps,
                         VideoSourceCapability& suggest) override {
    video_sender_ = sender;
}
```

**Sending.** `onMicStartSend()` and `onStartSend()` are where audio and video transmission begins. Audio goes out through the stored sender, and only when that pointer is non-null:

```cpp
if (audio_sender_) {
    audio_sender_->Send(data, len, sampleRate);
}
```

Video frames are sent with `video_sender_->sendVideoFrame(y, u, v, w, h, 0, rotation)`. The video class also implements `onPropertyChange(...)`, which the guide leaves empty.

**Stopping.** The matching stop callbacks are `onMicStopSend()` for audio and `onStopSend()` for video.

**Uninitialization.** In `onMicUninitialized()`, the microphone sets `audio_sender_` to `nullptr`, so the null check blocks any later `Send` call.